`ZoomSDKMeetingAICompanionController` is the AI Companion controller in the Zoom Meeting SDK for macOS. In the Objective-C example from the partner-built Zoom plugin for Claude, the app imports `<ZoomSDK/ZoomSDK.h>`, calls `[[ZoomSDK sharedSDK] getMeetingService]`, and then calls `[meetingService getAICompanionController]` to obtain it. Its `isAICompanionEnabled` method returns a `BOOL`, and `getAvailableFeatures` returns an `NSArray` of `NSNumber` values.

```objc
#import <ZoomSDK/ZoomSDK.h>

ZoomSDKMeetingService *meetingService = [[ZoomSDK sharedSDK] getMeetingService];
ZoomSDKMeetingAICompanionController *aiController = [meetingService getAICompanionController];

BOOL isEnabled = [aiController isAICompanionEnabled];
NSArray *features = [aiController getAvailableFeatures];
```